Kwame runs a weekly pub quiz and drafts his questions with Claude Free on an Android phone. He has been opening each old quiz chat, deleting it and moving to the next, which is slow with twenty of them.

Claude for Android can delete multiple conversations at once. Kwame opens the side menu and taps "Chats," "All chats," or "View all," whichever he sees. If none of those appears, he taps "Search." He then touches and holds one conversation to select it, and taps any other conversations that he wants gone. Tapping the trash icon brings up a confirmation prompt, where he taps "Delete."

These steps apply to consumer products such as Claude Free and Claude Pro. The selected chats leave his conversation history immediately and are deleted from Anthropic's back-end systems within 30 days.